**Valid pairing, still a 400 with Opus 5.6 as advisor**

*Executor is `claude-sonnet-5`, advisor is `claude-opus-5-6`. That's a more capable advisor, yet the Claude API gives me `400 invalid_request_error`. What else could cause it?*

Check data retention. The advisor tool (beta) returns that same error when the advisor model requires data retention and your organization doesn't meet the requirement. Claude Opus 5.6 is such a model, so the request can fail even though the pairing of executor (the request's main model) and advisor is valid. An organization in that position should use `claude-opus-5-5` as the advisor:

```json
{
  "type": "advisor_20260301",
  "name": "advisor",
  "model": "claude-opus-5-5"
}
```

A `claude-sonnet-5` executor accepts this advisor.